**Q: I figured a red or yellow flag in the Small Business plugin's contract review is just a one-line warning like "bad liability clause." Is that right?**

No, the flags in the worked SaaS example for the contract-review skill in Anthropic's Small Business plugin carry three things. Each red or yellow flag first quotes the contract clause verbatim, for instance "Vendor may terminate this Agreement immediately upon Customer's material breach." It then explains in plain terms what the clause means for the business, labeled "Problem" on red flags and "Concern" on yellow flags. Finally it gives an "Ask for" recommendation, the change to request from the vendor. That recommendation usually includes suggested replacement contract language: three of the four flags in the example do, with the auto-renewal flag being the exception.